Mei is a front-end engineer at a language school, and her project already builds its JavaScript with a bundler. She has seen both a package and a script-tag option for adding Zoom video to a web page and wonders which to pick.

The Zoom plugin's reference for the Zoom Video SDK for Web marks NPM as the recommended installation and treats the CDN as a fallback strategy. Mei installs the package, which is named `@zoom/videosdk`:

```bash
npm install @zoom/videosdk
```

Because she uses a bundler, she brings in the default export under the name `ZoomVideo` and creates a client from it:

```javascript
import ZoomVideo from '@zoom/videosdk';

const client = ZoomVideo.createClient();
```

This import form belongs to the NPM and bundler route. A page loading the SDK from the CDN gets a differently named global instead.